**`system`, `tools` and fixed fields: who blocks the change**

`system` and `tools` become locked when a Claude API message thread (beta) receives its first response, and the SDK helper itself refuses any turn that alters them. Fixed fields, whose values are stored with the thread, are enforced by the API, which answers a mismatch with a 400 `thread_fingerprint_mismatch` error. Two workarounds exist. Create a new thread from `thread.params`, or call `thread.fork()` and update the fork ahead of its first turn. A fork retains thinking blocks, so changing `system` or `tools` on a model with preserved thinking calls for the params with thinking blocks removed.